A cosmetics company stopped selling one lipstick shade under its registered name, and nobody is sure whether any stock still ships. The trademark attorney sees a maintenance declaration coming up and needs to know whether it can simply be filed.

According to the portfolio skill in the ip-legal plugin of Anthropic's claude-for-legal repository, a §8 trademark declaration requires use in commerce. For that reason, `/ip-legal:portfolio --audit` includes a use-in-commerce check, for trademarks only, that flags marks approaching §8 when the register marks them `use_in_commerce: false` or their use is uncertain. They appear in the audit under "§8 approaching on uncertain-use marks". Such a mark needs either a use audit before filing or an excusable nonuse declaration. The skill does not file either document; the attorney handles the next step.